**User-driven mode in /pdf-viewer:fill-form: what's the call, and what happens?**

In the user-driven approach of the `/pdf-viewer:fill-form` command (PDF Viewer plugin, anthropics/knowledge-work-plugins), Claude calls the `display_pdf` tool with this option set:

```
elicit_form_inputs: true
```

The plugin's server then detects the form's fields and prompts the user to enter values before the viewer opens. Once the values are in, the filled PDF is displayed. The command recommends this route for simple forms whose fields are well labeled. For complex forms or forms with cryptic field names, it points to the AI-assisted approach, which calls `display_pdf` without the elicit option.